**`$1` versus `$issue` with a missing argument in a Claude Code skill**

`$1` is an indexed placeholder and `$issue` is a named placeholder, and Claude Code treats them differently when no argument exists at their position. The indexed one stays in the skill content as literal text. The named one expands to an empty string. Of the two, only the named placeholder counts as having received an argument, which matters because Claude Code appends `ARGUMENTS: <your input>` to the skill only when no placeholder received one.